**Decision guide: who starts the new sign-in after `invalid_grant`?**

An app that uses Sign in with Claude (in beta, so behavior can change and it might not suit production use) keeps access to a user through a refresh token. It receives lasting access only when the user approves offline access. Sooner or later a refresh can come back with `invalid_grant`, and three questions follow.

**Is the user still signed in?** No. Treat them as signed out, and direct them to a fresh sign-in that asks for offline access.

**Does the cause change the response?** It doesn't, and the error code alone won't reveal the cause. These situations all lead to the same code:

| What happened | Refresh result |
| --- | --- |
| The user clicked **Log out of all devices** on claude.ai | `invalid_grant` |
| The refresh token expired | `invalid_grant` |
| The refresh token was replaced by a newer one | `invalid_grant` |
| The user unlinked the app | `invalid_grant` |

Since an expired or replaced token looks the same as an unlink, a message such as "You disconnected this app" may be false. "Sign in again to continue" is accurate in every row.

**Where does the app keep tokens?** This answer decides who begins the sign-in.

- *On each device*, for example one set on a phone and another on a laptop: wait for the user to start it, such as by pressing a sign-in button. A later sign-in with offline access ends the earlier tokens, including those on the user's other devices, so an automatic sign-in on the phone would cut off the laptop without the user choosing that.
- *In one place per user*: send the user to sign in again, then store only the newest refresh token.

Refresh errors other than `invalid_grant` fall outside this guide and are covered by the platform's sign-in errors reference.